At `thinking.display: "omitted"`, every `thinking` block that Claude Fable 5.2 returns is empty, so a harness cannot tell which tool-calling steps carried a progress update for the user. Switching to `"summarized"` or `"updates"` (the latter is beta and needs the `thinking-display-updates-2026-08-18` header) fixes that. The harness can then tally back-to-back steps that have neither a `text` block nor a non-empty `thinking` block, and remind the model to speak once several pile up. This approach, counting silent steps and sending a reminder, depends on platform support for mid-conversation system messages.